**Exercise: find the faults in this iteration log**

A developer is hill-climbing a Claude-powered meeting-notes app, that is, improving it step by step against a fixed eval as in the `/claude-api hillclimb` workflow. A proper round runs the eval, reads the failures, changes something in the codebase and runs again, repeating until the score stops moving or the budget is gone. Read the log and name what went wrong.

> Monday: Ran eval. "Action items" has the worst average. Rewrote that part of the prompt.
> Tuesday: Edited several unrelated things together. Score rose. Kept everything.
> Wednesday: Tried a few ideas and reverted some. Don't remember which.
> Thursday: Opened the scoring cases that still fail and adjusted the prompt until they passed.

**Answers**

*Monday* skipped the reading step. The fix came from a summary statistic, while the diagnosis should come from the actual transcripts of the failing cases.

*Tuesday* lost attribution. The score moved, yet the developer cannot say which edit produced the effect, and one of the retained edits may be hurting.

*Wednesday* left no clean record of what was tried, so discarded ideas may be attempted again and the history cannot be reconstructed.

*Thursday* tuned on the cases used for scoring. The resulting number flatters the app and misleads its author.

**Discussion.** The developer did run, edit and re-run all week, because those mechanics are easy. Each fault is a lapse of discipline, and discipline is what decides whether the loop works.